**Q: If I write an allow rule that covers a tool, is every use of that tool guaranteed to go through with no approval step? TypeScript Agent SDK.**

Not every use. In the Claude Agent SDK for TypeScript, a call that an `allowedTools` entry or a settings allow rule approves runs without invoking your `canUseTool` callback, the custom function that replaces the permission prompt. There is a limit, though: some actions are not auto-approved by any permission mode, and an allow rule doesn't pre-approve those either.

Having a matching rule is therefore no guarantee for that class of actions, so don't build your agent on the assumption that an allow rule lets them run unattended.